**Editing tracing options at two depths without dropping environment values (Java)**

Custom OpenTelemetry options for the Anthropic Java SDK can retain whatever `fromEnv()` picked up, provided they are derived from those values. Derivation happens at two depths: the outer options object has its own builder, and the trace options nested in it have another. The snippet below changes only a nested value, rebuilding each layer with `toBuilder()` from the object that `OpenTelemetryOptions.fromEnv()` returns.

```java
var envOptions = OpenTelemetryOptions.fromEnv();
var traces = envOptions.traces().toBuilder()
    .contentMode(OpenTelemetryContentMode.CONTENT)
    .build();
var options = envOptions.toBuilder().traces(traces).build();
```